**Two layers of failure in tool search**

The Claude API's tool search tool lets Claude find deferred tool definitions on demand. Its problems surface at two different moments, and the HTTP status shows which moment you are in.

**Before processing: status 400.** Some requests never run. The API answers with an `invalid_request_error`, and two mistakes in tool search setup cause it:

- Every tool is deferred: "At least one tool must have defer_loading=false. All tools cannot be deferred."
- A reference names a tool with no definition: "Tool reference 'unknown_tool' not found in available tools"

**During execution: status 200.** Once the request is accepted, the search itself can still fail. The status stays 200 and the failure sits inside the response body:

```json
{
  "type": "tool_search_tool_result",
  "tool_use_id": "srvtoolu_01ABC123",
  "content": {
    "type": "tool_search_tool_result_error",
    "error_code": "invalid_tool_input",
    "error_message": "Invalid regular expression pattern: missing ) at position 1"
  }
}
```

Four `error_code` values are defined. `invalid_tool_input` means the search input was bad, as with this malformed regex or a pattern longer than 200 characters. `unavailable` means the search couldn't run, for example after a timeout or when the service was unavailable. `too_many_requests` means the rate limit for tool search operations was exceeded. The fourth value, `execution_time_exceeded`, is defined but never returned by tool search, since timeouts are reported as `unavailable`.

**Outside both layers: the empty result.** A search can run correctly and match nothing. Its nested content has type `tool_search_tool_search_result`, the same type as a successful match, and its `tool_references` array is empty. That outcome is not an error. The nested `type` field is what separates it from a failed search, which always reads `tool_search_tool_result_error`.